# Glossary: terms for checking Anthropic's access to your data

These terms come up when you use Access Transparency on Claude Platform.

**Access Transparency.** A feature that gives you a record whenever someone at Anthropic views your data. It doesn't cover every piece of data in an organization, and records exist only for the access that it covers.

**`anthropic_access` event.** The form that an Access Transparency record takes. Finding one means that a person at Anthropic viewed your data.

**Activity Feed.** The part of the Compliance API where `anthropic_access` events are delivered. You can read the events only while the Compliance API is on.

**Compliance Access Key and Admin API key.** The two kinds of key that you can use to read the events, as long as the key can read the Activity Feed. Claude Platform on AWS is the exception. It uses no Compliance API key, and each request is signed with AWS credentials.

**Reason codes.** The list that explains why Anthropic accessed content. After you find an `anthropic_access` event, look up its reason there.

**Transparency log.** The means of verifying the Access Transparency events themselves. Reason codes answer why an access happened, while the transparency log is for checking the event.

**Customer-owned storage.** Your own bucket, used with Enterprise Frontier Safeguards, where Anthropic's systems write Sealed Safety Data and read it back to run automated safety monitoring. On Claude Platform, Access Transparency currently keeps no record for data held there, so a feed with no `anthropic_access` events tells you nothing about it.

**AWS CloudTrail.** A separate record in your own AWS account. Consult it to learn about Anthropic's calls to your Amazon S3 bucket.